The `description` of `example_search_users`, a tool in the mcp-builder skill's example for MCP (Model Context Protocol) TypeScript SDK v2 from Anthropic, covers pagination, maps plain-language requests to arguments, and redirects to `example_get_user` when an ID is known. The description of `example_get_user` points back to the search tool for finding IDs.

```typescript
description: `Search Example users by name or email.

Returns one page of matches. When more matches exist, the result says so and gives next_offset; call again with that offset for the next page.

Examples:
  - "Find people on the marketing team" -> query="marketing"
  - "Look up john@acme.com" -> query="john@acme.com"
Use example_get_user instead when you already have a user ID.`,
```